**Reference: how a social studies plan maps to `lesson.json`**

In the `k12-lesson-plan-creation` skill from the anthropics/k12-teacher-skills repository, a lesson plan is written out as `lesson.json`. The parts of a social studies plan become that file's `sections` array. In teaching order they are At a glance, Compelling & supporting questions, Lesson goals & background for the teacher, Source set (2 sources), Lesson sequence, Exit ticket, and If you adapt this lesson.

The template's formatting hints translate into block types that the renderer understands:

| Formatting hint | Block type |
|---|---|
| Blockquote | `callout` |
| Bold label | `labeled` |
| List | `bullets` |

One callout has a fixed duty. In "At a glance", a `special` callout holds the standard verbatim, and it is the only word-for-word quote in the plan; every other mention uses the standard's code and a short gist. The rest of "At a glance" states the grade band, the time, the materials named plainly, the C3 inquiry focus in plain words (C3 being the inquiry design framework the lessons follow), and a one-line arc such as this example from the skill:

```
Hook 5 -> source work 20 -> discussion 15 -> exit 10
```

That line makes the shape of the lesson visible before any detail.

Two further names handle reuse. All social studies lessons must show at least one visual scaffold on the student page: the `source_card` excerpts, a `fill_table` evidence organizer, or a timeline. It is registered once in `shared` and pulled through `from_shared`, which puts the same scaffold in the lesson plan with the rationale for the teacher next to it.